The owner check `"repository_owner": "your-org"` is a defense-in-depth addition to a GitHub Actions rule for Workload Identity Federation (WIF), which grants short-lived Claude API tokens. Placed under `claims`, it compares the token's dedicated owner claim with your organization, guarding against edge cases in how the `sub` (subject) claim is parsed. It works alongside `subject_prefix`:

```json
"match": {
  "subject_prefix": "repo:your-org/your-repo:ref:refs/heads/main",
  "audience": "https://api.anthropic.com",
  "claims": {
    "repository_owner": "your-org"
  }
}
```